An email-drafting product flips all of its traffic from Claude Sonnet 5 to Claude Sonnet 5.6 in one deploy. Within moments the Claude API returns 429 errors, even though token usage is under the organization's per-minute rate limits.

The cause is a ramp limit, which caps how quickly an organization's token usage on a model can grow. A sharp jump in usage can trigger 429s on its own. Every model has its own ramp limit, so heavy use of Sonnet 5 does not prepare Sonnet 5.6 for the same load.

On the Messages API, `error.details.error_code` set to `ramp_limit_exceeded` confirms the diagnosis. The team should wait at least the seconds given in `retry-after`, hold at a level that succeeds, and move traffic across gradually, adding at most one step per minute. The error message usually states the step.